**When a customer sends three texts in a row**

Tunde runs a support bot for a furniture shop. Customers often fire off several short texts before the bot answers, and he wrote code that glues them together because he feared a rejected request.

The Claude API's `messages` parameter already handles this. Claude models are trained on alternating `user` and `assistant` turns, and consecutive turns with the same role are combined into a single turn. Each input message must be an object with a `role` and `content`:

```json
[
  {"role": "user", "content": "My table arrived."},
  {"role": "user", "content": "One leg is missing."}
]
```

These two messages are treated as one `user` turn. The ceiling that Tunde must respect is 100,000 messages in a single request. The same `messages` format applies when he measures a conversation with the beta `POST /v1/messages/count_tokens` endpoint.